A Zoom webhook request with an invalid signature gets status 401 and the text "Unauthorized", while a valid one is passed to `handleEvent(event, payload)` and answered with 200. One event skips the signature check: when `event === 'endpoint.url_validation'`, Zoom's Challenge-Response Check (CRC) request, the server replies to it first and returns.

```javascript
if (event === 'endpoint.url_validation') {
  return handleCRC(req, res);
}
```

This ordering belongs to the `/webhook` handler of the basic Express.js server in the Zoom plugin's `webhook-server.md`, in Anthropic's knowledge-work-plugins repository.